**After stripping `tool_reference` blocks from an async call's follow-up result, the result is empty. Send it anyway?**

No. On the Messages API, what you do next depends on which kind of result triggered ``a `tool_result` that holds a `tool_reference` block``.

For a progress update, remove the blocks, and remove the whole result if nothing else was in it. If the `user` message is then empty, skip the request and send the call's next result when it's ready.

For a late result that ends the call, remove the blocks but keep the result. If it has no `content` left, add short text saying how the call ended.

Claude doesn't receive what you remove, so if it might need those blocks, turn the call into an ordinary call instead.